About three and a half hours is how long Claude Desktop keeps trying when the inference provider is unreachable at run time, in third-party (3P) deployments on v4.16336.0 (released 2026-11-03). The earlier limit was roughly one hour. Users hear from Claude at the first failure, at the final result, and whenever a new sign-in is holding tasks up. This retry behavior belongs to recurring scheduled tasks.